**How user and managed classifier rules combine in Claude Code**

Suppose a developer's user settings and the organization's managed settings each define `soft_deny` rules for the auto mode classifier. Claude Code joins the entries of the two arrays, and it does the same for `environment`, `allow` and `hard_deny`. All four arrays contain rules written in prose, and a Boolean called `classifyAllShell` sits beside them. With nothing configured, built-in rules are all the classifier has. The object that groups these fields is `autoMode`, whose scope is user or managed settings.